**How quickly file reads exhausted a 200K-token window**

Three turns were all that a file-reading agent got through before its context would have been too large for a 200K-token window, the limit on earlier Claude models. By then it had attempted 8 file reads and recorded 2 notes, and the last request to fit held 168,242 tokens. The next request would have been rejected by the API. These figures came from replaying an existing token trajectory against the 200K limit, and they describe the Claude Cookbook's baseline research-agent run (March 20, 2026), which used no context management.